The eval health checklist is a list of checks for evaluation suites used in Claude API development, and it has two jobs. For a new eval, each item is a construction requirement: the runner that executes cases, the grader that scores outputs and the case set should satisfy it by default, not after someone flags a gap. For an existing eval, the same list is a verification pass, completed before anything is built on top of that eval.